**When one of the folders is missing during the SSH settings folder swap**

Swapping the settings folder for Claude Desktop SSH remote sessions, as root on the host, expects both a new folder and a current one:

```bash
test -d /etc/claude-desktop-ssh.new &&
mv -fT /etc/claude-desktop-ssh /etc/claude-desktop-ssh.old &&
mv -fT /etc/claude-desktop-ssh.new /etc/claude-desktop-ssh && echo swapped
```

A missing current folder makes `mv` report that there is no `/etc/claude-desktop-ssh`, and the third line alone finishes the job. A missing new folder produces silence, with no error and no confirmation, and the whole repair must be redone from the step that creates `/etc/claude-desktop-ssh.new`. The confirmation to look for is the word `swapped`.